`mcpServers` is the top-level key in Claude Code's `.mcp.json` file, and it lists Model Context Protocol (MCP) servers by name. The fields inside each entry differ by server type. For an HTTP server, `url` is the endpoint Claude Code connects to. For a stdio server, `command` and `args` are the program it runs.

```json
{
  "mcpServers": {
    "claude-code-docs": {
      "type": "http",
      "url": "https://code.claude.com/docs/mcp"
    },
    "playwright": {
      "type": "stdio",
      "command": "npx",
      "args": ["-y", "@playwright/mcp@latest"]
    }
  }
}
```